A cron string copied from another scheduler may not work for a Managed Agents deployment. Shortcuts like @daily, an extra seconds or year field, and the characters L, W, # and ? all fall outside what the beta Claude API supports. The accepted form is plain POSIX cron with five fields: minute, hour, day-of-month, month and day-of-week. Sunday can be written as 0 or as 7, and 9am on weekdays is "0 9 * * 1-5". The string goes in `schedule.expression` of `POST /v1/deployments`, alongside the required `timezone`.

```json
"schedule": {"type": "cron", "expression": "0 9 * * 0", "timezone": "America/Los_Angeles"}
```